Once `/math-proof:siege` (math-proof plugin, Claude Code) has removed its leading settings, it examines what is left. If that is a single line which, taken whole, is the path of an existing file, the file becomes the problem file. Before the check, surrounding whitespace and one pair of enclosing quotation marks are removed and backslash-escaped spaces are read as spaces; existence is tested with Read or Glob, not the shell. Text that is neither an existing file nor something that can only be a file path is the problem statement, verbatim, line breaks included.